A chess club app assembles each tournament's results as a JSON string in Go. Before sending them to the Claude API, the code writes a temporary file, reopens it, uploads it and deletes it. Crashes leave stray files behind.

The detour through the disk is unnecessary. The Anthropic Go SDK types its upload parameters as `io.Reader`, so content held in memory works as well as a file from the filesystem. `strings.NewReader` turns the string into a reader, and the `anthropic.File()` helper attaches a file name and a content type, which a plain string reader doesn't supply.

```go
fileMetadata, err := client.Files.Upload(context.TODO(), anthropic.FileUploadParams{
	File: anthropic.File(strings.NewReader("my file contents"), "custom-name.json", "application/json"),
})
if err != nil {
	panic(err)
}
fmt.Println(fileMetadata.ID)
```

The app replaces `"my file contents"` with its results string. After a successful upload, `fileMetadata.ID` holds the ID of the file.